**I figured Claude Code Desktop runs its own private simulator, hidden from Apple's tools. So I can't reuse the one I already have running, right?**

Both assumptions are off. The iOS Simulator pane in Claude Code Desktop (public beta on macOS) shows your app running in Apple's iOS Simulator, on simulator devices that Xcode provides. A device that Claude boots also appears in Apple's Simulator app, or in Device Hub if you're on Xcode 27. It works in the other direction too: when you already have a simulated iPhone or iPad booted, Claude can install your app on that device.